**`data: "@./scan.pdf"` in `ant messages create`**

`"@./scan.pdf"` is a file reference, a quoted path with an `@` prefix that the `ant` CLI replaces with the file's contents. Placed in the `data` field of a `document` block inside the structured `--message` value, it sends a PDF to the Claude Messages API. A `text` block beside it carries the instruction.

```bash
ant messages create \
  --model claude-opus-5-6 \
  --max-tokens 1024 \
  --message '{role: user, content: [
    {type: document, source: {type: base64, media_type: application/pdf, data: "@./scan.pdf"}},
    {type: text, text: "Extract the text from this scanned document."}
  ]}'
```